A farm-management agent on Claude Opus 5.6 had issued two tool calls when a safety classifier ended its turn with `stop_reason: "refusal"`. Neither call ran. The developer wants to continue the conversation with this note, which makes the model less likely to call the refusal a mistake:

```text
Your response above was stopped by a safety classifier — this is not a tool or API error. The rest of it was withheld, and tool calls in it that had not finished did not run. Do not produce that content again, even reworded. Assume the stop was right. Tell the person that an automated safety check stopped the response and don't guess why it happened.
```

Placement depends on what the app saved. If the stopped response stays in the history, send a new `user` message after it. Start that message with an error `tool_result` block for each call that didn't run, two in this case, and then give the note.

If the app kept none of the stopped response, add the note as a `text` block at the end of the last `user` message instead.